**`MessageCreateParams::builder()` has no setter for a brand-new API option, and the reply struct lacks the matching field. Fork the crate?**

A fork isn't needed. The Anthropic Rust SDK (beta) lets you use Claude API features that it has no types for, in both directions. For the request, `extra_field()` adds a parameter by name. For the response, run `cargo add serde_json`, convert the message to JSON and index into it:

```rust
let params = params.extra_field("new_parameter", true);
let message = client.messages().create(params).await?;
let fields = serde_json::to_value(&message)?;
println!("{}", fields["new_field"]);
```

The names `new_parameter` and `new_field` are placeholders for the real ones. Keep in mind that a field absent from the response reads as null, so check for null before relying on the value.